# Questions and Answers: Oversight and Investigation of Claude Usage

*What do these integrations build on?*
They use the Claude Compliance API, which is offered to Claude Enterprise plans and Claude Platform customers and which lets third-party platforms monitor Claude activity. For Claude Enterprise it includes conversation content, session content from Cowork and Claude Code, and activity feed events. For Claude Platform it provides activity feed events, without prompts or model responses.

*Which integration produces reports measured against a company's own policies and controls?*
Vanta does. Its AI Governance product assembles an AI inventory from Claude Enterprise chats plus Claude Code and Cowork sessions, and compliance teams use it to monitor Claude usage and create audit-ready reports.

*Can any Vanta customer turn it on?*
No. It is a beta limited to select Vanta AI Governance customers on Claude Enterprise. January 2027 is the planned date for general availability.

*Is there an option that serves legal teams as well as security staff?*
Theta Lake addresses security, compliance, and legal teams together. Its integration lets them apply Theta Lake's Investigation, Analytics, and Regulatory Compliance capabilities to the way Claude is being used.

*Which tool follows misuse through an entire session?*
Varonis supports investigation of misuse across full sessions. It also monitors usage and assesses AI-related risk with data context.

*What does Tenable contribute?*
Tenable uses visibility into user interactions to detect malicious and suspicious activity, so that an organization can roll out Claude Enterprise broadly and still see how users engage with it.

*Where does Vero Security fit?*
Vero Security supplies security insights and the context needed for governance and policy enforcement, which helps teams monitor, manage, and scale Claude adoption.